**Q: Are there any numbers on how much a verification step cuts false positives in LLM vulnerability scanning?**

Anthropic gives two approximate results in its May 27, 2026 guide "Using LLMs to secure source code," drawn from the security teams it worked with. Adding an adversarial verifier, an agent prompted to disprove each finding, roughly halved the rate of non-exploitable findings from the discovery phase. Requiring that verifier to also build a proof of concept confirming the exploit brought the false positive rate to near zero. According to Anthropic, the two steps together helped significantly reduce the load on the later stages, triage (setting patching priority) and patching.